Hours of manual effort can go into a single status report when someone has to open each tool, read through messages and hunt for the updates and decisions that matter. Handing that search to Claude in Claude.ai cuts the job to minutes. Because Claude can query the connected tools together and organize what it finds, the person can focus on making decisions instead of copying and pasting into documents.